**Q: Moving from Amazon Bedrock to Claude Platform on AWS. What happens to our model strings and our retirement tracking?**

Both change. Claude Platform on AWS uses the Claude API model IDs, not Bedrock-style IDs. For Claude Opus 5.6, `global.anthropic.claude-opus-5-6` becomes `claude-opus-5-6`, and for Claude Haiku 5.5, `anthropic.claude-haiku-5-5` becomes `claude-haiku-5-5`. Where the Claude API has an alias for a model, Claude Platform on AWS uses the dateless form.

The lifecycle differs too. Amazon Bedrock sets its own lifecycle dates, whereas Claude Platform on AWS follows Anthropic's first-party model lifecycle. After the move, track Anthropic's dates for the models that you call.